**Configuring a proxy allowlist for Managed Agents credential traffic**

Some teams route their API calls through a proxy that forwards only listed method-and-path pairs. Here is what such a proxy needs in order to pass credential management for Claude Managed Agents, which is in beta.

A credential is one secret, and it is always stored inside a vault, the container in which Anthropic manages credentials for the developer. The URLs reflect that nesting: each credential route names its parent vault and begins with `/v1/vaults/{vault_id}/credentials`. One prefix rule therefore matches all of them. A proxy that needs finer rules can list the routes individually:

```
POST   /v1/vaults/{vault_id}/credentials
GET    /v1/vaults/{vault_id}/credentials
GET    /v1/vaults/{vault_id}/credentials/{credential_id}
POST   /v1/vaults/{vault_id}/credentials/{credential_id}
DELETE /v1/vaults/{vault_id}/credentials/{credential_id}
POST   /v1/vaults/{vault_id}/credentials/{credential_id}/archive
POST   /v1/vaults/{vault_id}/credentials/{credential_id}/mcp_oauth_validate
```

The first pair is CreateCredential, which puts a new secret into an existing vault, and ListCredentials, which enumerates what the vault holds. The three routes ending in `{credential_id}` are GetCredential (returns the credential's metadata), UpdateCredential and DeleteCredential. Updates travel as `POST`, so a rule that forwards only `GET` and `DELETE` on that path blocks them. The sixth route is ArchiveCredential. The last, McpOauthValidate, validates a single MCP OAuth credential picked out by both IDs.

A dashboard that only displays credentials can be limited to the two `GET` lines.

The proxy must also forward these headers untouched:

```
anthropic-beta: managed-agents-2026-04-01
anthropic-version: 2026-10-21
Authorization: Bearer <key>
```

The version shown is an example value, and the key may arrive in `x-api-key` as an alternative. The SDK supplies the beta header on `client.beta.vaults.*` calls, while hand-built HTTP requests include it themselves.